**`mouse_move` (Claude beta browser toolset)**

`mouse_move` is one of the actions in the browser toolset of the Claude beta Messages API. It moves the pointer to a viewport coordinate, a point in the browser viewport measured in pixels, and does not click. The input type for the action is `BetaBrowserMouseMoveInput`, and its calls are `tool_use` blocks carrying `name: "mouse_move"` together with `toolset_name: "browser"`.